# Questions about where the Claude apps gateway places Bedrock guardrail input tags

These answers concern `input_tagging`, a key in the `guardrail` block of an Amazon Bedrock upstream in the Claude apps gateway's `gateway.yaml`. It requires Claude Code v2.1.316 or later on the gateway server and adds the input tags that a guardrail's prompt attacks filter needs.

**Which value tags Claude's own messages?**
`all_messages` tags `user` and `assistant` messages. `all_messages_and_system` tags every message as well as the system prompt.

**Which value reaches the system prompt?**
Only `all_messages_and_system`, which also tags mid-conversation system messages. Under the other three values the system prompt stays untagged.

**How do `user_messages` and `last_message` differ?**
`user_messages` tags the `user` messages, while `last_message` tags only those sent since Claude's last reply.

**What does `last_message` do when there is no recent user text?**
If the `user` messages since Claude's last reply hold no text to tag, the gateway tags the mid-conversation system messages since that reply instead. For this rule, a tool call counts as a reply.

**Does the widest value cover the whole request?**
No. The gateway leaves tool definitions, tool call inputs, images and PDFs untagged, among other content, and narrower values also omit some messages. Don't count on the guardrail to evaluate those parts. A developer who deliberately puts text where no tag goes isn't stopped by any `input_tagging` value.

**What happens if the key is left out?**
The gateway adds no input tags, so a filter that Amazon Bedrock applies only to tagged input doesn't run on gateway traffic.